Google Cloud Storage buckets used as customer-owned storage for Enterprise Frontier Safeguards (EFS, beta) clear out Sealed Safety Data through their own lifecycle rules. Each object of Sealed Safety Data is deleted after it's 28 days old. Leave those rules exactly as they are, because they must not be changed. The 28-day lifecycle deletion described here is specific to Google Cloud Storage buckets.